For AI agents to reason and act on an organization's trusted data, definitions and knowledge, they need business context, and one plugin in the Claude marketplace presents itself as a supplier of it. The context on offer is described as both governed and live, and it is intended for users as well as their agents. That plugin is Jedify, which can be added to Claude from its listing at claude.com/marketplace/plugins/jedify.